Which model, in which workspace, is consuming the most tokens? A developer at a sports-recap app has been answering that by hand-tagging every Claude request in a database.

The beta Usage and Cost Analytics API on Claude Platform does the breakdown itself. A request accepts up to five `group_by[]` dimensions, including `model`, `workspace_id`, `api_key_id`, `service_tier`, `product` and `actor`. With a Console organization's Admin API key:

```bash
curl --globoff \
  "https://api.anthropic.com/v1/organizations/analytics/usage?starting_at=$START&group_by[]=model&group_by[]=workspace_id" \
  -H "x-api-key: $ANTHROPIC_API_KEY" \
  -H "anthropic-beta: analytics-usage-cost-2026-08-24"
```

curl needs `--globoff` because the parameter names contain `[]`. A dimension left out of the grouping is `null` in the results, so `api_key_id` is `null` for this query. To see per-key numbers, the developer adds `group_by[]=api_key_id` as a third dimension.